**Local checkout of anthropic-sdk-go, separate app. How do I point the app at my copy?**

Edit the app's `go.mod` file so that it has a replace directive, which maps the SDK's module path to your local directory. The CONTRIBUTING.md of anthropics/anthropic-sdk-go shows how to do this from the command line:

```sh
$ go mod edit -replace github.com/anthropics/anthropic-sdk-go/v2=/path/to/anthropic-sdk-go
```

The left side of the `=` is the module path of the Anthropic SDK for Go, `github.com/anthropics/anthropic-sdk-go/v2`, including the `/v2` suffix. Replace `/path/to/anthropic-sdk-go` on the right side with the location of your source copy. The `go.mod` being edited belongs to the project that uses the SDK.